**A customer deployed the EFS storage stack and asked me how to find the key, the region and the file version. Do they have to dig through resources?**

No, the stack's outputs list them. The CloudFormation template for an Enterprise Frontier Safeguards (EFS) customer-held Amazon S3 bucket has eleven outputs. Four describe the setup: `BucketName` is the bucket, `BucketRegion` is the region of both the bucket and the key, `KeyArn` is the KMS key that encrypts the bucket, and `TemplateVersion` is the file's version, with the value `"2"`.

The other seven are the IAM role ARNs: `IngestRoleArn`, `ReadRoleArn`, `MaintenanceRoleArn`, `MediaErasureRoleArn`, `VerifyRoleArn`, `TranscriptsRoleArn` and `ReviewRoleArn`.